`ant auth print-credentials` with no flags prints the entire credentials JSON, not the bare token. Placing that output in an `Authorization` header on a Claude API request yields an empty response or an HTTP/2 protocol error. For headers, always add `--access-token` to this `ant` CLI command. It always reads the named or active profile, and a set `ANTHROPIC_API_KEY` doesn't override credential printing.